**What sorts of detection rules can Claude create in Sumo Logic Cloud SIEM?**

Two kinds: match rules and threshold rules. With the Sumo Logic plugin from the Claude marketplace, Claude can both query detection rules and create them, as part of the plugin's Cloud SIEM capability. Querying is handled by `rules___getRule` and `rules___getRules`. Creation has a separate tool for each kind, with `rules___createTemplatedMatchRule` for match rules and `rules___createThresholdRule` for threshold rules. Those four tools are the complete set that the plugin lists under the `rules` prefix.